Every Monday, a senior associate has to tell the rest of the deal team how far the investigation of a target has come, and she wants files she can share rather than a chat transcript. The final step of the `dd-checklist` skill, in the private-equity vertical plugin of Anthropic's anthropics/financial-services repository, defines three outputs.

The default deliverable is an Excel workbook with a tab per workstream, a workstream being one area of diligence such as Financial or Legal. With it comes a summary dashboard that shows % complete by workstream, outstanding items and red flags. The third output is a weekly status update format for the deal team, which fits her Monday report. According to the repository's README, outputs from its agents are staged for human sign-off, and users are responsible for verifying them.